# Questions and Answers: Fit and Integration Signals in the S&P Global Corp Dev Tear Sheet

S&P Global's tear-sheet skill has a Corporate Development (Corp Dev) profile built around the question "should we buy this, and what would integration look like?" Evidence for the answer comes from both qualitative analysis and financial rows.

**Which technology finding counts as a strong integration signal?**
A target that already uses the acquirer's technology. The Technology / Product Complement bucket of Strategic Fit Analysis directs Claude to explain why that matters. The same bucket examines the target's tech stack, its technology vendors, and whether it fills a gap in the acquirer's portfolio.

**How does the sheet treat competition?**
The Competitive Displacement bucket considers whether the target competes with the buyer or whether the purchase removes a competitor from the market. It identifies the target's key competitors and describes how the landscape would shift after the deal.

**Which financial metric speaks to integration complexity?**
FCF Conversion, defined as free cash flow over EBITDA (FCF/EBITDA). The skill's reference reasons that businesses with high capital expenditure (capex) are harder to integrate.

**What does R&D intensity reveal?**
By the reference's account, it indicates the share of the target's value that rests on intellectual property versus services.

**Where do those numbers appear?**
They are in the 3-year Financial Summary, which is similar to the IB/M&A profile's table but stresses R&D and capital efficiency. Revenue, Revenue Growth %, Gross Margin %, EBITDA and EBITDA Margin % come first, followed by R&D Expense, R&D as % of Revenue, Capex, Free Cash Flow and FCF Conversion (FCF/EBITDA).